**Q: I'm new to this and writing a parser before I've made a single call. When I fetch a skill by ID from the Claude API, what keys should I expect back?**

The beta Get Skill endpoint (`GET /v1/skills/{skill_id}`) returns a `BetaSkill` object. Its example 200 response has seven top-level fields: `id`, `created_at`, `display_name`, `latest_version_id`, `source`, `type` and `updated_at`. Six of them hold strings in that example, while `source` is a nested object.

```json
{
  "id": "skill_01JAbcdefghijklmnopqrstuvw",
  "created_at": "2024-10-30T23:58:27.427722Z",
  "display_name": "display_name",
  "latest_version_id": "latest_version_id",
  "source": {
    "type": "custom"
  },
  "type": "skill",
  "updated_at": "2024-10-30T23:58:27.427722Z"
}
```

The values shown for `display_name` and `latest_version_id` are placeholders.